**Q: If a replayed diagnosis nails the root cause, fix and routing, it always gets a ✅ in the On-Call Kit, doesn't it?**

Not always. In Anthropic's On-Call Kit, `eval/replay.md` has the grader check two hygiene boxes on every diagnosis besides the grade. The fresh-reader test asks whether someone who missed everything would have to say "wait, what's X?" about any noun; bare deltas, definite articles with no in-message referent and chart-pattern names all fail it. The second check is that links resolve, meaning every claim's evidence link opens to the thing it claims. A diagnosis that is ✅ Correct but fails hygiene is recorded as ⚠️ Partially correct, with the failing sentence quoted. The kit treats hygiene failures as playbook bugs too.